A dollar figure derived from a bill that the user merely reported should not read as the analyst's finding. Take a user who states a Claude API bill of $1,000 a month and a cost lever whose ceiling is sized at 20%. The report asserts the 20% of current bill, and $200 follows by multiplication on the user's own number. It therefore appears only in parentheses, following the pattern "(~ $Y at your reported $X/mo)".